On Monday, a market analyst named Devendra chatted with Claude all afternoon without trouble. On Tuesday he ran out much sooner, although he had sent fewer messages and his plan had not changed. Tuesday's work involved large spreadsheets, web lookups and one very long thread.

Claude's usage limits depend on more than the plan and the count of messages. These factors also affect them:

- message length
- file attachment size
- the length of the current conversation
- tool usage, such as Research or web search
- model choice
- effort level
- creating and using artifacts
- multi-step tasks, like running code, creating files or browsing websites

Devendra's Tuesday touched at least three of these: attachment size, tool usage and conversation length. When his allowance drains faster than expected, he can compare the day's work against this list to find the likely cause.